Residents next to a manufacturer's plant have sued over nightly noise and fumes, although nobody from the plant has set foot on their property. A paralegal on the defense team is asked to list what the residents must show. She turns to the private nuisance entry in the element templates of the claim-chart skill, in the litigation-legal plugin of Anthropic's claude-for-legal repository. Based on Restatement (Second) of Torts § 821D, it has four baseline elements:

1. The plaintiff's interest in the use and enjoyment of land.
2. Substantial and unreasonable interference with that use and enjoyment.
3. Causation by the defendant's conduct, whether intentional or negligent.
4. Damages.

Entry onto the land does not appear in this list. The templates are a baseline only, so the supervising attorney checks the local pattern jury instruction or statute, which controls.